"Which vendor has Anthropic vetted?" asks a procurement lead at a game studio, comparing three products that would sit between the developers' coding tool and the model provider. A colleague adds that one of them could also send requests to another company's model.

Both ideas run into limits on using an LLM gateway with Claude Code. An LLM gateway is a service that forwards Claude Code's requests to a provider, and any gateway that exposes a supported API format works. Anthropic, however, doesn't endorse, maintain, or audit third-party gateway products, so there is no Anthropic approval for the lead to rely on, and the studio deploys its chosen product from that product's own documentation. Anthropic also doesn't support routing Claude Code to non-Claude models through any gateway, so the colleague's plan is unsupported whichever of the three products the studio picks.